**Our engineers all have admin rights on their laptops. Claude Code managed settings are still tamper-proof, aren't they?**

They aren't. Claude Code applies managed settings above user, project, local and `--settings` values, apart from a few security-sensitive exceptions where a stricter lower-level value still counts. That ranking doesn't protect the managed source itself, though. A developer who is an administrator on the machine can edit that source directly.

This limit is why MDM tooling can redeploy the profile or file on a schedule, and why the HKLM registry and the macOS managed preferences domain exist as places to deliver policy. With local administrators on your fleet, plan for the managed source being editable on those machines.